`client.Beta.MemoryStores.Memories.List` is the beta method of the Anthropic Go SDK that lists the memories in a memory store, using GET /v1/memory_stores/{memory_store_id}/memories. It takes a context, the `memoryStoreID` and an `anthropic.BetaMemoryStoreMemoryListParams` value. Its result is `*pagination.PageCursor[anthropic.BetaManagedAgentsMemoryListItemUnion]`, so the page's element type is a union and not the plain `BetaManagedAgentsMemory` type.

```go
client.Beta.MemoryStores.Memories.List(ctx context.Context, memoryStoreID string, params anthropic.BetaMemoryStoreMemoryListParams) (*pagination.PageCursor[anthropic.BetaManagedAgentsMemoryListItemUnion], error)
```